**Compaction, `/rename` and rendering in Claude Code 2.1.70**

Claude Code 2.1.70 improved compaction, the step that summarizes a conversation, so that images are preserved in the summarizer request. Keeping them allows the prompt cache to be reused, which makes compaction faster and cheaper. The same version made the `/rename` command work while Claude is processing; earlier it was silently queued. Re-renders of the prompt input during turns were also reduced by about 74%.